**Handoff memo: the terminal client for our Claude Managed Agents test bot**

You are inheriting a small Go program that talks to one Managed Agents session (beta, through `client.Beta` in the Anthropic Go SDK). Text moves in two directions, and each direction has its own mechanism.

*Inbound: the agent's words.* The terminal prints replies while they are still being produced, using live previews. We never stitch fragments together ourselves, because the SDK does. Four pieces make it work: the stream is opened with `EventDeltas: []anthropic.BetaManagedAgentsDeltaType{"agent.message"}`, a `var acc anthropic.BetaManagedAgentsEventAccumulator` is declared before the loop, `acc.Accumulate(event)` runs for every event, and each `event_delta` triggers a repaint from `acc.AgentMessageText(event.EventID)`.

*Outbound: our tool's output.* The agent calls a custom tool that runs the test suite on our side. We build the answer in this helper, where `callID` is the ID of the `agent.custom_tool_use` event and `summary` is a line such as "All 42 tests passed.":

```go
result := anthropic.BetaManagedAgentsEventParamsUnion{
    OfUserCustomToolResult: &anthropic.BetaManagedAgentsUserCustomToolResultEventParams{
        CustomToolUseID: callID,
        Content: []anthropic.BetaManagedAgentsUserCustomToolResultEventParamsContentUnion{{
            OfText: &anthropic.BetaManagedAgentsTextBlockParam{Text: summary},
        }},
    },
}
_, err = client.Beta.Sessions.Events.Send(ctx, session.ID, anthropic.BetaSessionEventSendParams{
    Events: []anthropic.BetaManagedAgentsEventParamsUnion{result},
})
```

`Content` is a slice of unions and not a string, which is why even one line of text is wrapped in `OfText`.

Please leave the gate in front of this helper intact. It reads `evaluated_permission` on the event, holds an `ask` until the call is confirmed, and for a `deny` skips both the test run and the `Send`.